# Questions and answers on Claude Desktop v2.31226.0 (2026-10-08)

**Which managed configuration keys were new?**
There were two. `otlpAttrMaxChars` is an integer that sets the length limit for telemetry attributes. `desktopHome`, labeled Desktop home, is an enum whose values are `standard` and `off`. For local-file or bootstrap configuration they take this JSON shape:

```json
{
  "otlp": { "attrMaxChars": "<integer>" },
  "chatSurface": { "desktopHome": "<standard|off>" }
}
```

**Could Claude's file tools still change a folder marked `ro` over SSH?**
No. For folders marked `ro` in `allowedWorkspaceFolders`, SSH sessions came into line with local Code sessions. Enforcement is missing on Windows hosts, and on hosts with Claude Code managed settings of their own unless `parentSettingsBehavior` is `merge` there.

**What did `claudeAiImport.automatic3pImport` add?**
It began carrying Cowork artifacts, projects, memory, global instructions, and scheduled tasks from both Cowork and Code. Uploaded plugins came along unless `userPluginUploadsEnabled` was off, and saved skills unless `skillCreationEnabled` was off. It also moved the optional plugins a user had switched on, when they came from the organization's plugins directory or from a marketplace served from its gateway's or bootstrap server's own address.

**Did computers that had moved under an earlier release miss out?**
They did not, because the additional items were brought over on them as well.

**How did the 1M context preference change?**
With `inferenceModels[].prefer1m` or `modelPrefer1mContext`, each model that offers 1M and has the preference appeared once in the model picker. Its new sessions started at 1M, whatever entry a user had picked before. In prior releases, only the first model's starting selection was moved.